**How to tidy an Evernote account with the Evernote plugin for Claude**

The Evernote plugin in the Claude marketplace works through the Evernote MCP server, a connection between a user's Evernote account and their AI tools. One of the features on its listing is titled "Keep your account organized." A cleanup can proceed in this order.

1. **Build the structure.** The server can create notebooks and Spaces as work grows. The tools for these containers include `create_notebook`, `rename_notebook`, `move_notebook`, `create_space` and `get_space`.

2. **Read before filing.** To decide where a note belongs, ask Claude to open it. The server fetches the note's full content, its tags and its attachments.

3. **Move notes.** Notes can be moved between notebooks, so misfiled material can be sent to the right place.

4. **Fix the tags.** Tags can be added to notes and removed from them. The tags themselves can be renamed and re-parented, meaning placed under a different parent tag. The tag tools include `create_tag` and `edit_tag`.

5. **Clean up the text.** Titles and bodies can both be updated, and any new note can be created in the right notebook from the start.

6. **Recover mistakes.** The listing says the server can restore anything that ends up in the trash.

Each of these steps acts on the user's actual notes. The listing states that all activity takes place inside the user's own Evernote account and under the permissions the user already holds.